`client.Beta.MemoryStores` is the beta service of the Anthropic Go SDK that manages memory stores. Its six methods are `New`, `Get`, `Update`, `List`, `Delete` and `Archive`, all on paths that start with /v1/memory_stores. The service also carries two sub-services: `Memories`, for the individual memories inside a store, and `MemoryVersions`, for memory versions.

```go
client.Beta.MemoryStores.New     // POST   /v1/memory_stores
client.Beta.MemoryStores.Get     // GET    /v1/memory_stores/{memory_store_id}
client.Beta.MemoryStores.Update  // POST   /v1/memory_stores/{memory_store_id}
client.Beta.MemoryStores.List    // GET    /v1/memory_stores
client.Beta.MemoryStores.Delete  // DELETE /v1/memory_stores/{memory_store_id}
client.Beta.MemoryStores.Archive // POST   /v1/memory_stores/{memory_store_id}/archive
```